Apollo.io's connector for Claude searches Apollo's database for companies using six criteria: industry, size, technology stack, funding, hiring, and headcount growth. The Claude marketplace listing also says that the connector can find companies using a specific technology, along with the senior people who work there. Apollo itself is described as a B2B sales intelligence and sales engagement platform.